**`✘ Connection error` in Claude Code**

`✘ Connection error` is a Model Context Protocol (MCP) server status that Claude Code prints with no failure detail appended. The exception text it would otherwise show there can embed the expanded server URL, and that URL can carry secrets. This sets it apart from `✘ Failed to connect`, which does come with a detail giving the HTTP status or error code and any error text from the server.